**Q: Zoom Revenue Accelerator comments: read, edit, delete. Which scopes?**

Three OAuth scopes cover those operations, per the granular scopes reference in the Zoom plugin, a partner-built Claude plugin in Anthropic's knowledge-work-plugins repository. Comments on a Revenue Accelerator conversation are read with `zra:read:list_conversation_comments`, edited with `zra:update:conversation_comment` and deleted with `zra:delete:conversation_comment`. The matching endpoints are "Get conversation comments", "Edit conversation comment" and "Delete conversation's comment". Each scope also has an `:admin` form:

```
zra:read:list_conversation_comments:admin
zra:update:conversation_comment:admin
zra:delete:conversation_comment:admin
```

The resource names are not uniform. Reading uses the plural `list_conversation_comments`, whereas editing and deleting use the singular `conversation_comment`.